**Seeing who made and shared a member's own plugin**

Members of a Claude Team or Enterprise organization may build plugins or skills for their own use, share them, or ask to publish them. An Owner who wants to know the creator of such an item, the people it has been shared with, and whether a publish request exists finds all of that in **Organization settings**, on the item's page.